**Q: Procurement hasn't settled on a cloud vendor yet, and our stack is PHP. What are my options for reaching Claude other than calling the Claude API directly?**

The Anthropic PHP SDK gives you six platform integrations on top of the Claude API itself. Grouped by vendor, they are:

- **AWS:** Amazon Bedrock (`bedrock-mantle`), Amazon Bedrock (`bedrock-runtime`), and Claude Platform on AWS, whose client is in beta.
- **Google Cloud:** Claude Models on Google Cloud (Google managed), and Claude Models on Google Cloud (Anthropic managed), whose client is in beta.
- **Microsoft:** Microsoft Foundry.

Each of the six has its own client class in the SDK, so the offering that procurement picks decides which class your PHP code creates.